**Claude Tag: "Claude is off in channels shared across your Slack workspaces"**

"Claude is off in channels shared across your Slack workspaces" is a notice from Claude Tag, the Claude app that responds to `@Claude` in Slack. It can appear in place of an answer in a channel that spans more than one workspace inside a Slack Enterprise Grid. The cause is an admin's choice: Claude has been turned off for channels shared across those workspaces.